# Questions administrators ask about connector authentication in Claude Desktop on 3P

These answers concern entries in `managedMcpServers`, the key that defines MCP servers and bundled connectors. A headers helper is the script in `headersHelper` that prints an auth header.

**Will users be asked to approve our helper script?**
Only for one delivery route. When a bootstrap server delivers `headersHelper` or `headersHelperArgs`, the value applies after the user approves it, unless machine-scoped device management set that server's address. `trustBootstrapDelivery` overrides this default. An MDM profile, the local configuration file and the Enterprise Admin Console all set the values without approval.

**Can we pass the API key as an argument?**
No. Arguments can be read in the app log and by other processes on the device. `headersHelperArgs` is a string array for non-secret values, passed one per item in order, and the script gets no arguments when it is unset. Empty strings, double quotes, percent signs and control characters are not allowed.

**How often does the script run?**
With the defaults, its headers are reused for 300 seconds (`headersHelperTtlSec`), and a mid-session re-run starts 60 seconds before that period ends (`headersHelperRefreshBufferSec`). If the script typically needs longer than the buffer, raise the buffer above its runtime.

**How does the GitHub connector authenticate?**
An entry with `server` set to `github`, labeled **GitHub** in the in-app configuration window, takes an optional `clientId` for a GitHub OAuth app that has device flow enabled. With the field blank, each person connects through their GitHub CLI sign-in. Older versions drop a GitHub entry that has no `clientId`.